**The Claude Cookbook data analyst agent sets networking to "unrestricted". I figured that's the recommended setup, so can I ship it to production as is?**

No, change that setting before production. The cookbook's Claude Managed Agents environment (the container template that sessions run in) has this line in its Python config:

```python
"networking": {"type": "unrestricted"},
```

It is there for one purpose, which is to let the agent load plotly from its CDN for the report's charts. The side effect is much wider than that one download: with `unrestricted`, the agent can reach any address on the internet. For a production deployment, use a host allowlist instead of `unrestricted`.